**A timestamp that looks like a deadline but isn't**

Transcoding a long clip takes several minutes in a video editing service. Its developer reads `expires_at` from the paused API response, schedules the reply just before that moment, and finds that the results keep arriving after Claude has given up on them.

The service runs programmatic tool calling with Claude Opus 5 on the Claude API: Claude's Python, running in a code execution container (`code_execution_20260120` or later), calls the transcoding tool and pauses for the application's answer. That code stops waiting for a result after about 4 minutes. The `expires_at` value falls after the call has already timed out, so it must not be used as the deadline.

The application should send each tool result back as soon as it can. When the tool is too slow for that window, consider implementing faster tool execution.